# How to list and fetch MCP prompts from a Python client

A server that speaks the Model Context Protocol (MCP) can offer prompts, which are sets of user and assistant messages for a client to use. A Python MCP client needs two methods to work with them: one to discover the prompts and one to retrieve a chosen prompt. In both methods below, `self.session()` gives the client's session with the server.

## Step 1: Implement `list_prompts`

Start with discovery. Call the session's `list_prompts` method and return the `prompts` array from its result, which holds all prompts available from the server.

```python
async def list_prompts(self) -> list[types.Prompt]:
    result = await self.session().list_prompts()
    return result.prompts
```

## Step 2: Implement `get_prompt`

Next, add retrieval of one specific prompt. Pass the prompt name and an arguments dictionary to the session's `get_prompt` method. The prompt comes back with the arguments interpolated into it.

```python
async def get_prompt(self, prompt_name, args: dict[str, str]):
    result = await self.session().get_prompt(prompt_name, args)
    return result.messages
```

## Step 3: Use the keys that the server expects

Build `args` with the keys that the prompt function on the server expects. The MCP server passes the dictionary entries to that function as keyword arguments, and this is how dynamic content is inserted into the prompt template. The type hint `dict[str, str]` shows that both keys and values are strings.

## Step 4: Send the messages to Claude

Take the return value of `get_prompt` and feed it directly into Claude. The contents of `result.messages` already form a conversation.